Kwame, a systems administrator at a university library, is reviewing a colleague's plan for an automated helper in the staff's Zoom chat. Before approving it he wants the technical basics on one line each: where it sends, how it authenticates, what permission it holds, and what its messages look like.

The Zoom Plugin's API Selection Guide gives these for the Zoom Chatbot API, which sends messages as a bot. The endpoint is:

```
POST https://api.zoom.us/v2/im/chat/messages
```

Authentication uses the Client Credentials grant, so no user has to log in. The scope is `imchat:bot`, and it is added automatically. Messages take the form of rich cards with components. Kwame can check the plan against those four points; an endpoint under `/v2/chat/users/...` would belong to the user-level Team Chat API instead.